Amara teaches a night class in web design and wants her bot to take part in one channel of the class's Discord server, with several students involved.

In the Discord plugin for Claude Code, guild channels (channels on a server) are opt-in per channel ID, so she needs that channel's ID. IDs are Discord snowflakes, which are numeric. To get one, Amara enables Developer Mode in Discord, right-clicks the item and chooses Copy ID.

The plugin's quick setup describes only the default pairing flow for a single-user DM bot. For groups and multi-user setups like hers, the place to look is the plugin's ACCESS.md file. It covers DM policies, guild channels, mention detection, delivery config, skill commands and the `access.json` schema.